**I'm fairly new to the field and don't use the same tools as most people there. Does Code with Claude's inclusion policy say anything about that?**

Yes. The Code with Claude Code of Conduct names technology choices, professional background, career stage and level of experience among the traits covered by its commitment to a harassment-free, inclusive experience. The same commitment covers gender, gender identity or expression, age, sexual orientation, disability or accessibility needs, physical appearance or body size, race, ethnicity, national origin, native language, religion or lack thereof, and any other personal characteristic. The policy also says sexual language and imagery are not appropriate in any conference context, including talks, workshops, social events and online channels associated with the conference.